**Q: Our Claude Platform organization has several workspaces. I was planning a user profile per workspace. Sound right?**

No, don't create user profiles for workspaces. A user profile identifies an end customer so that Anthropic can attribute that customer's traffic, and it is owned by the organization as a whole. Its `uprof_` ID is therefore valid on requests sent through any of the organization's workspaces.

One case breaks that rule: a workspace that has a different user profile attached to it. The ID of another user profile doesn't work through such a workspace, and the attachment can be neither replaced nor removed.